**Q: I gave my Claude Managed Agents session a budget of "500", expecting $500 of room, and it halted early with `budget_reached`. Is the session dead?**

It's paused, and the unit explains why it stopped so soon. A budget's amount is in cents, so "500" is $5. For $500 you would have needed "50000".

The `budget` you set at session create is a hard cap on that session's spend. When spending hits it, the session pauses with `budget_reached`. To resume, change the budget or remove it.

Scheduled deployments, which run an agent on a cron schedule, have deployment budgets for the same purpose. Managed Agents is in beta.